**Forum thread: "KeyError at `content_block_stop` when streaming tools from Claude" (Python)**

*Question.* I stream from `claude-opus-5-6` with the Anthropic Python SDK, and my tool sets `eager_input_streaming` to `True` so its input arrives unbuffered. I keep input strings in a dict and parse on every `content_block_stop`. I get `KeyError` on blocks that aren't tool calls, and now and then `json.loads` blows up. I also seeded each entry with the `input` from the start event, which is a dict, so `+=` failed. What should the loop look like?

*Accepted answer.* Seed with an empty string. The start event's `input: {}` is deliberately an object that only holds the block's place in the content array, while the value is built from `partial_json` strings. The contract has three steps: begin with `""` when a `tool_use` block starts, append on each `input_json_delta`, and parse at the stop event. Each step needs a filter:

```python
tool_inputs: dict[int, str] = {}

with client.messages.stream(
    model="claude-opus-5-6", max_tokens=1024, tools=tools, messages=messages
) as stream:
    for event in stream:
        match event.type:
            case "content_block_start" if event.content_block.type == "tool_use":
                tool_inputs[event.index] = ""
            case "content_block_delta" if event.delta.type == "input_json_delta":
                tool_inputs[event.index] += event.delta.partial_json
            case "content_block_stop" if event.index in tool_inputs:
                raw_input = tool_inputs[event.index]
                try:
                    parsed = json.loads(raw_input)
                except json.JSONDecodeError:
                    print(f"Invalid tool input: {raw_input}")
                else:
                    print(f"Tool input: {parsed}")
```

Here `client`, `tools` and `messages` are the ones you already have, and `json` must be imported. The dict holds one string per content block, keyed by `event.index`. Entries exist only for `tool_use` blocks, so the test `event.index in tool_inputs` skips all other blocks and removes your `KeyError`.

The second crash comes from the mode you enabled. Fine-grained tool streaming gives no guarantee of valid JSON, so catch `json.JSONDecodeError`, handle `raw_input` in that branch, and touch `parsed` only under `else`.